Before writing typed models for a university's conversation browser, a backend developer wants to know whether each transcript page says anything about the session itself or carries only messages.

It carries both. On Claude Platform, the Compliance API's remote session messages endpoint (`/v1/compliance/apps/sessions/remote/{session_id}/messages`, for Claude Enterprise organizations only) returns three top-level fields. `session` is an envelope that describes the conversation, `data` is a paginated array of messages, and `next_page` drives pagination. A response trimmed to an empty `data` array shows the envelope's twelve fields:

```json
{
  "session": {
    "id": "cse_01WpQrStUvXyZaBcDeFgHjK6",
    "organization_uuid": "91012d09-e48b-438e-a489-1bebfd8fa6f9",
    "user": {
      "id": "user_01WxYzAbCdEfGhJkMnPqRsTu",
      "email_address": null
    },
    "agent_id": null,
    "started_by_user": null,
    "status": "active",
    "created_at": "2026-07-01T17:04:05Z",
    "updated_at": "2026-07-01T18:00:41Z",
    "product_surface": "cowork_remote",
    "claude_project_id": null,
    "scheduled_task_id": null,
    "tags": {}
  },
  "data": [],
  "next_page": null
}
```

On this endpoint, `user.email_address`, `started_by_user`, and `claude_project_id` are always `null`, so the models must allow that.